How much disk does an hourly job eat? A car-rental company's engineer asks this before letting an agent recheck fleet availability every hour on a self-hosted Claude Managed Agents server running on Kubernetes.

The answer is larger than expected. A scheduled deployment starts a new session for every run, and the self-hosted server doesn't archive the sessions of finished runs. On Kubernetes, each of those sessions keeps a 10 GiB volume unless `sandbox.workspace.size` is changed. Twenty-four runs at 10 GiB add 240 GiB a day, and that total keeps growing until the sessions' volumes are freed.

The engineer has two levers: change `sandbox.workspace.size` so each session's volume differs from the 10 GiB default, and plan a regular routine that frees the volumes of finished sessions.